On a busy morning at a newsroom, Leila's script was adding Claude to a breaking-story Slack channel while a colleague was working on the same channel. Her request ended in HTTP 409, and she needs to know what was saved.

The beta Claude Tag API returned the error code `slack_channel_set_up_settings_conflict`. It describes a sequence: the request set the channel up, and something else then changed the channel or removed it. Nothing of the `settings` she sent was stored. The details name the channel in `slack_channel_id`, which starts with `slch_`.

The code covers both a change and a removal, so Leila cannot tell from it alone what state the channel is in. She looks the channel up before resending her settings:

```
GET /v1/organizations/claude_tag/slack_channels/{id}
```